**Shorter prompts become cacheable**

A 700-token prompt is too short to cache on Claude Sonnet 5, whose threshold is 1,024 tokens, yet it clears the bar on Claude Opus 5.6, where 512 tokens is enough. Applications arriving from Claude Opus 4.8, 4.7, 4.6, 4.5 or 4.1 see a lower threshold as well, and no code edits are needed to benefit. In prompt caching this threshold is called the minimum cacheable prompt.